**Error codes of Get Bundle Credential**

Get Bundle Credential, the beta Claude API endpoint that retrieves one credential of a Claude Tag Bundle, lists four specific error codes. Each one is the value of `error.details.error_code` in the response body, and each comes with HTTP status 403:

- `api_key_scope_missing`
- `claude_tag_writes_not_enabled`
- `compliance_configuration_restricted`
- `organization_level_scoped_api_key_required`

The Claude API's general HTTP errors remain possible as well.